Priya builds database tooling and has just agreed to run a Model Context Protocol (MCP) Interest Group, the kind of group that discusses a topic and gathers use cases. So far she has called meetings when she felt like it, decided the topics on the spot, and posted a summary a week later if she remembered.

SEP-2149, MCP Group Governance and Charter Template, a Final process proposal created 2025-01-15, sets a firmer baseline. Every Lead of a Working Group or Interest Group (in an Interest Group the Lead is called a Facilitator) schedules and facilitates regular meetings. The Lead builds the agenda together with participants and publishes it beforehand. Meeting notes must be published within 48 hours.

For Priya, that means asking attendees for topics, posting the agenda in advance, and making sure a Monday call has its notes online by Wednesday.